# Architecture decision record: certificates for our Claude Enterprise MCP tunnel

**Status:** accepted.

**Context.** We are deploying an MCP tunnel stack for Claude Enterprise with Docker Compose. Its proxy, `mcp-proxy`, needs a server certificate issued by a certificate authority (CA) that the tunnel trusts. Three options exist. They are tried in a fixed order, and the first one that fits is used.

**Options, in order.**

1. *Your own server certificate.* This fits when the CA key must stay out of the deployment, and it is the only option that achieves that. We would create a dedicated CA and handle issuing and renewing the proxy's certificate ourselves. We have no such requirement, so we moved on.
2. *Your own CA.* This fits when the deployment can't be given a setup token or has no access to `api.anthropic.com`. We would create the CA, and its key would be in the deployment. Our host can reach that hostname, and an Owner (an Owner or Primary Owner in claude.ai) can issue us a token, so this condition is not met either.
3. *Setup token.* This applies when neither earlier option fits.

**Decision.** We use a setup token. The stack's setup component will generate both the CA and the server certificate, then register the CA on the tunnel through the tunnel certificate API, using the Owner's token.

**Consequences.**

- The CA key will be in the deployment.
- Setup depends on the tunnel certificate API, which is in beta.
- Whoever holds the setup token can add or revoke a CA on the tunnel.
- The engineer tells the Owner that a setup token is needed.

**Revisit if** the deployment loses access to `api.anthropic.com` or can no longer have a setup token (option 2), or the CA key has to leave the deployment (option 1, which takes precedence even when option 2 also fits).